**Avoiding a shared credential for your inference provider**

A shared credential has to be handed out and later rotated. An interactive sign-in removes that work, so it's the recommended choice for any inference provider that offers one. In a Claude Desktop 3P deployment, signing in to Claude doesn't authenticate a user to the provider, since the two steps are independent. Administrators pick the provider method in the Enterprise Admin Console, on the **Connection** page, in the field called **Credential kind**.